Asked to add a chat assistant to a gym chain's membership app, a developer gets stuck immediately. Nobody can say whether it should only answer questions, link to class schedules, or also quote membership prices, so it is unclear which systems it must connect to.

Before building a customer support chatbot with Claude on Claude Platform, outline an ideal customer interaction that defines how and when customers are expected to interact with Claude. The outline helps determine the solution's technical requirements. For the gym, a step such as "member asks for a price" suggests a quoting tool. A simple format alternates what the customer does with how Claude responds. Writing the actual words of the exchange can also be useful, because it gives a sense of the ideal tone, response length and level of detail that Claude should have.